A private equity vice president has a possible acquisition on his desk and a tight window to form a view. His team's usual method, gathering filings data, financials and call transcripts separately and then reconciling them, takes weeks.

Due diligence and research is one of the common uses of Claude for Financial Services. The product synthesizes data from multiple sources, which accelerates deal analysis from weeks to days. Its Model Context Protocol (MCP) connectors link Claude directly to providers such as Daloopa, for fundamentals and KPIs from SEC filings, and S&P Global, for Capital IQ Financials and earnings call transcripts. His team asks questions in natural language and gets responses with source citations. The firm needs valid licenses for the providers it connects, and the product is built for research and analysis, not investment advice.